The Product Legal plugin in the Claude marketplace includes seven skills: `cold-start-interview`, `customize`, `feature-risk-assessment`, `is-this-a-problem`, `launch-review`, `marketing-claims-review` and `matter-workspace`. Alongside them it includes `launch-watcher`, which runs daily and monitors the launch tracker. Between them, these components cover setup, changes to the practice profile, launch and feature review, quick questions, marketing copy, matter management and advance notice of upcoming launches.